Omar's platform team at a travel company uses Claude Platform on AWS. A colleague handed him a snippet for shelving finished agent sessions, but it points at `api.anthropic.com` and expects an Anthropic API key, whereas Omar's shell holds AWS credentials.

Archive Session, a Managed Agents beta endpoint, has a form for Claude Platform on AWS. The POST goes to a regional `aws-external-anthropic` host, and curl signs it with AWS SigV4:

```bash
curl https://aws-external-anthropic.$AWS_REGION.api.aws/v1/sessions/$SESSION_ID/archive \
    -X POST \
    -H 'anthropic-version: 2026-10-21' \
    -H 'anthropic-beta: managed-agents-2026-04-01' \
    --aws-sigv4 "aws:amz:$AWS_REGION:aws-external-anthropic" \
    --user "$AWS_ACCESS_KEY_ID:$AWS_SECRET_ACCESS_KEY" \
    -H "x-amz-security-token: $AWS_SESSION_TOKEN" \
    -H "anthropic-workspace-id: $ANTHROPIC_AWS_WORKSPACE_ID"
```

The `--aws-sigv4` option names the region and the service, and `--user` supplies the access key ID and secret access key. Two further headers complete the example: `x-amz-security-token` carries the session token, and `anthropic-workspace-id` carries the workspace ID.